**Custom tools: the request and the execution**

Custom tools are run by the developer, not by Claude. On Claude Platform the sequence has three parts: Claude asks to call the tool, the developer's code runs it, and that code returns the result. Claude's share is limited to the request, so a custom tool produces a result only when the application executes it.